Silent output and a crash are the two ways that reading a Claude API response goes wrong in Ruby. The first line below matches nothing, because it compares a Symbol with a String. The second raises `NoMethodError` on reaching a ThinkingBlock, a ToolUseBlock or any other entry that isn't a TextBlock.

```ruby
message.content.each { |b| puts b.text if b.type == "text" }  # wrong
message.content.each { |b| puts b.text }                      # unsafe
message.content.each { |b| puts b.text if b.type == :text }   # correct
```

In the Anthropic Ruby SDK, the fix is to test `.type` against `:text` before calling `.text`.